Rosa maintains a support tool built on the Claude API. Whenever she edits her prompt, she pastes three or four sample questions into a notebook, reads the answers, and decides by feel whether things improved. After a dozen edits she can no longer remember which version handled which question well.

A prompt evaluation pipeline fits her need. The Claude Academy course "Building with the Claude API" describes it as a fixed workflow applied to a dataset of test cases, where each test case is one input to try. For every test case, the pipeline does three things:

1. Merge the test case with the prompt template.
2. Send the merged prompt to Claude.
3. Evaluate Claude's output with a grader, the component that assigns a score.

Rosa saves her sample questions as the dataset, and each prompt version then goes through the same steps and produces scores.